**Reference: integration status in the corporate-legal plugin**

During setup, the cold-start-interview skill of Anthropic's corporate-legal plugin has Claude check which connectors work. A connector links the plugin to an outside service through MCP tools.

**Supported services.** The plugin can work with virtual data rooms (Intralinks, Datasite, Box), board portals (Diligent, BoardEffect), document storage and Slack. All of them are optional, since core features run with file access alone. A feature whose connector is absent falls back to a manual alternative instead of failing silently.

**The test.** An entry in `.mcp.json` makes a connector *available*. Only a connector that actually responds is *connected*. The skill tells Claude to call a simple MCP tool, such as a list or a search, and to award ✓ only on a successful response, never on configuration alone. Its stated reason is that confusing the two destroys trust.

**The three states.**

- ✓ means connected and tested.
- ⚪ means configured but not verified, used when there is no way to probe the connector. It comes with a one-line how-to for confirming in the MCP settings.
- ✗ means not found. The report names the manual fallback and explains how to connect.

**Connecting Box.** The skill's example wording gives two routes. In Claude Cowork, go to Settings → Connectors → Add → Box → sign in. In Claude Code, add the Box MCP to the config or use `/mcp`. The plugin works without Box, with the user pasting documents, and connecting it makes document pulls automatic.

**Rechecking.** After adding a connector later, run:

```
/corporate-legal:cold-start-interview --check-integrations
```